**We've connected only a couple of folders to Claude and set them to Read only, so computer use on our Team plan can't touch anything else on the machine. Correct?**

That is mistaken. With computer use, the beta feature on Claude Team and Enterprise plans in which Claude takes screenshots and works in member-approved apps, folder limits and the Read only setting don't apply. Anthropic's November 20, 2026 announcement says that, through approved apps, Claude can open, change, or delete files outside connected folders. Your folder connections and Read only setting therefore do not confine what Claude does with files when it is working through an app that a member has approved.